Code that needs a meeting's UUID on Zoom Meeting SDK 2.x should use the webhook payload instead of calling `getMeetingUUID()`. On Video SDK 1.8+, starting video takes two calls, `startVideo()` and `renderVideo()`, where `startVideo()` alone was used before. On Web SDK 3.x, initialization moves to `client.init()` from `ZoomMtg.init()`. All three swaps are listed as deprecated method replacements in the SDK Upgrade Guide, part of the partner-built Zoom plugin for Claude in the knowledge-work-plugins GitHub repository.